Step one of the onboarding checklist for a community theater's ticketing chatbot says "create an AWS account," and step two says "call Claude on Amazon Bedrock." The volunteer who wrote it has left out a step in between.

Amazon Bedrock expects the account to ask for Anthropic's models before it uses them. The missing checklist item is to sign in to the AWS Console, open Bedrock, go to the Model Access page, and request access to Anthropic models.

The checklist also needs a note about location. Which Anthropic models are offered varies by AWS region, so a model seen in one region may be absent from another. AWS publishes documentation on model availability by region, and that is where the volunteer should look for the latest information before settling on a region for the chatbot.